A Claude Managed Agents session (beta) can go idle while an output file is still missing from the session-scoped Files API list. The lag may last a few seconds, and the remedy is to repeat the listing after a short delay. Once the file is listed, its upload has finished. This timing applies to files that the agent has written to the `/mnt/session/outputs/` directory in its sandbox.